Roughly 32 pieces per campaign, covering both marketing content and sales collateral and landing in Salesforce, for 50-100 campaigns a year: that is the output a Claude customer case study of June 29, 2026 attributes to Cox Communications' marketing agent, CAMI (Content and Audience Mapping Intelligent assistant). The case study says conversion, stalled under Cox's broad campaigns, started rising with the personalized material, and campaigns reached the market sooner.